# Questions From an Internal Tools Developer About the Agent SDK Workshop

**I finished the guided demo. How are the breakouts different?**
The guided demo (`01-guided-demo`) in Anthropic's Agent SDK workshop is a tour in which you flip a switch and observe the effect. The breakouts (`02-breakouts`) are closer to Lego assembly. You get a box of pre-built components and put together an agent yourself.

**What counts as a component?**
Tools and sub-agents are the two kinds. You choose a use case, decide which of them to combine, and decide how to instruct the agent that results.

**How much code will I write?**
None. A breakout involves a lot of prompt writing and quick iteration, along with the choice of components.

**My team builds internal tools. Which breakout fits?**
The match is `chief-of-staff/`, which is good for people working on workflow automation, productivity or internal tools. The agent that you build there does meeting prep, email drafting and exec briefings.

**Should I go straight to that one?**
If breakouts are new to you, `00-warmup/` is the recommended starting point. It gives you the briefing task that you already saw in the guided demo, so you can feel the change from watching to assembling.

**Where will my time go once I am in `chief-of-staff/`?**
Most of it will go to the prompt. Participants usually find that their component selection stops moving within the first 10 minutes, and the real work after that is prompt tuning.